**One fix, then a different failure**

On launch morning, a ferry operator's timetable chatbot, freshly moved from Amazon Bedrock to Claude Platform on AWS, fails on every message. After an admin changes an account setting, the failures continue, but the error text is different.

The developer has hit two separate web identity problems in sequence. The first was at account level: outbound web identity federation must be enabled once for each AWS account that hasn't used Claude Platform on AWS, and until then every request fails with a federation error. Bedrock never required that step. The second is at caller level. When the calling principal lacks `sts:GetWebIdentityToken` or `sts:TagGetWebIdentityToken`, requests come back as a 403 `permission_error`, and the message names the denied action. Granting both STS actions to the chatbot's role resolves it. Holding the `aws-external-anthropic` actions does not substitute for them.